**Does disabling Developer Mode in Claude Desktop on 3P block every extension that I haven't approved?**

No, its reach is narrower. The boolean managed-configuration key `developerModeEnabled` ("Allow Developer Mode", since version 2.37337.1) lets users turn on Developer Mode. With it off, the app's developer tools and the option to install an unpacked extension are unavailable.

Three cases fall outside the key. Unpacked extensions that are already installed keep working. An extension folder that someone copies into the app's extensions folder is not blocked. Packaged extensions, the `.mcpb` kind, aren't governed by `developerModeEnabled` at all and follow `isDesktopExtensionEnabled` instead.